The engineering team behind a grocery delivery app keeps a list of chores it would like to hand to a model: fix the rounding bug in the checkout total, write a function that parses coupon codes, summarize last month's order data, draft product blurbs, and read photos of damaged parcels. Each job has clear edges, and the team wonders whether one model can cover them all.

Claude Sonnet 5.6 is built for this kind of work, namely well-scoped coding, agent, and enterprise workloads. Its typical uses line up with the list: bug fixes, targeted code generation, data analysis, content creation, and visual understanding. Agentic tool use is another typical use, which matters if the team later lets the model call its order-lookup tools. To use the model on the Claude API, the team sets the model ID to `claude-sonnet-5-6`.